**Claude is in a channel that matches our `incident-` prefix. Does it automatically have the on-call's tools and repos there?**

By default, yes. With Claude Tag on-call (Team and Enterprise plans), a Slack channel matching your channel-name prefix gets the on-call's connections, repositories, and skills once Claude is in it. That default holds only when the channel has no guests and isn't shared with another workspace or organization. If Claude seems to lack its incident tools in a matching channel, check for guests and sharing first.

Separately, Claude doesn't work in channels your organization has turned off or blocked by name, so a matching name doesn't override that setting.